# Questions and answers: reading an Anthropic SDK request span

These answers apply to every OpenTelemetry span that the Anthropic SDK emits for a request, among them `anthropic.messages.create`, `anthropic.messages.count_tokens`, and `anthropic.messages.batches.<method>`.

**Why isn't `server.address` `api.anthropic.com`?**
That host is only the default. The attribute reports the host of the client's base URL, and a cloud platform's client reports that platform's host.

**How is `url.full` put together?**
It joins `url.scheme`, `server.address`, the port if the base URL has one, `url.path`, and `url.query`.

**Can `url.full` be missing?**
Yes. Whenever metadata-only mode leaves out `url.query`, it leaves out `url.full` as well.

**Which IDs does a span get from its URL path?**
It gets one `anthropic.<resource>.id` string attribute per ID in the path, named from the path in the singular. A request to `GET /v1/sessions/{session_id}/threads/{thread_id}` yields `anthropic.session.id` and `anthropic.session.thread.id`. A method that creates an object adds an attribute for the new object's ID.

**I never set a conversation ID. Why does `gen_ai.conversation.id` have a value?**
Without the `conversation_id` option, the attribute takes the ID of the session thread that the span belongs to.

**Why is `gen_ai.conversation.id` missing on my `anthropic.messages.create` span?**
The attribute is absent when no conversation ID was passed and the span has no thread. Pass the `conversation_id` option to fill it. The option is `conversationId` in TypeScript, Java, and PHP, `ConversationId` in C#, and `option.WithOpenTelemetryConversationID()` in Go.